Three pieces of information go into `values.yaml` when Claude Platform MCP tunnels (research preview) are installed by Helm with programmatic access: which federation rule to use, which organization is involved, and where each upstream MCP server is.

```yaml
api:
  wif:
    federationRuleId: "fdrl_..."
    organizationId: "00000000-0000-0000-0000-000000000000"
gateway:
  config:
    routes:
      docs: http://docs-mcp.internal:8080
```

The rule's `fdrl_...` ID belongs in `api.wif.federationRuleId`, the organization ID in `api.wif.organizationId`, and every server gets its own entry under `gateway.config.routes`.